The Multi Round-Trip Requests mechanism, specified in Model Context Protocol (MCP) proposal SEP-2322 (created 2026-02-03), replaces the earlier approach of sending server-initiated requests. Server-initiated requests are ones the server sends to the client, such as elicitation or sampling requests. The proposal states that this replacement is a breaking change. SEP-2322 is Final and preserved as a historical record, so the exact requirements to implement come from the current MCP specification and its changelog.